**I added a domain to our Claude Tag bundle, so why can't Claude write to that host?**

*I figured allowing the host meant allowing everything on it. Reads work fine.*

That is the default behavior. In an access bundle for Claude Tag (Claude working in Slack channels), a domain entry allows only read requests until you change its methods. To permit other requests, change the methods on that entry.

Two other details matter. A domain lets a host through with no credential attached, so it differs from a connection; if the service needs a credential, the domain entry won't supply one. And the entry takes the host, plus a port when the service isn't on 443, so include the port for a service listening anywhere else.